The team behind a managed security monitoring service needs a stand-in record for an attestation that has no event, and asks what it should contain and how long it should live.

In the Claude Compliance API's daily Security posture check, this is a row 10 placeholder: the endpoint shows an attestation that no stored Activity Feed activity accounts for. Build it from the response entry and mark it as having no activity. When applying the decision table (which yields Match, Expected, or Look into), read the placeholder as an `attested` activity at the entry's `attested_at`, whose value pairs with its `status`, if any does. For example, `attested_completed` pairs with `completed` while the attestation is in effect.

Update the placeholder's `status` and `state` on each run that shows the attestation. When an activity arrives whose `created_at` equals that `attested_at`, compared as times and not strings, replace the placeholder with it.